**One question that decides how to reconnect an active customer**

A team behind a construction bid summarizer is building a "Reconnect" button for contractors whose Claude organizations are still connected. They can't decide whether the button should cut the current connection first.

In Claude Platform OAuth Linked billing (beta), the answer turns on whether the active connection has a refresh token. It has one if the customer approved the `offline_access` scope.

* **It has a refresh token:** unlink the customer, then have them approve again. This holds even when the team lost its copy of the token.
* **It has none:** leave the connection in place and send the customer to approve again with the same `scope`, unless an access token leaked, which calls for an unlink first.

Because a lost token still counts, the button should go by the approved scope, since an empty secret store doesn't settle the question.